The Benevity plugin, listed on the Claude marketplace for finding and engaging with verified nonprofits, provides two tools. The first is named Benevity Nonprofit Search and the second is named Benevity Get Nonprofit Details. These are the only entries under the Tools heading of the plugin's listing, which describes the plugin as a way to search for trusted causes to donate to or volunteer with.